To skip up-front thinking on Claude Sonnet 5.5 and still receive progress updates that contain text, keep the effort level at `high`, `medium` or `low` and send `thinking: {"type": "between_tools"}` in the Claude Messages API request, with nothing else in the `thinking` object. The option is exclusive to Sonnet 5.5, so the same request sent to another model, such as Claude Sonnet 5.6 or Claude Opus 5.5, is answered with a 400 error.